**Getting past a conference page that everyone unlocks with the same code**

Tomás, a sales rep, wants Claude to pull the agenda from a trade conference site. The page is locked with a code that all attendees share.

In Claude Desktop's built-in browser, the panel where Claude browses beside a conversation, such a code counts as a shared passcode. Claude can ask Tomás to supply it, or it can offer one it found. A passcode that Claude finds stays in the chat.

Several conditions apply. Tomás must run the latest version of Claude Desktop, and some organizations don't have passcodes available. His company is on a Team plan, so Claude can offer a found passcode only when the **One-time sign-in codes** setting is on. The same requirement holds on Enterprise plans.